Finance at a video-captioning company has one request for the engineering team: adding Claude should not mean opening a new vendor account, because everything already goes through AWS. Claude is available on AWS in two forms, and both keep the account and billing that the company already has.

The first is Amazon Bedrock. AWS operates it, and it sits inside the AWS security boundary.

The second is Claude Platform on AWS. Anthropic operates it, and the charges are billed through AWS Marketplace.

The names are easy to confuse, so the team sorts them by operator. If the captioning company wants AWS to be the one running the service, Amazon Bedrock is the match. If it wants Anthropic to run the service while the bill arrives by way of AWS Marketplace, Claude Platform on AWS is the match.